The Imports tag of the Zoom Workforce Management API covers historical queue metrics with two operations. `Uploadhistoricalqueuemetrics` is a POST that uploads the metrics. `Viewhistoricalqueuemetricimoprtmeta` is a GET that retrieves the metadata of an import identified by `importId`; the ID is spelled with "imoprt" in the Zoom plugin's reference file in Anthropic's `knowledge-work-plugins` repository.

```
POST /workforce-management/imports/historical-queue-metrics
GET /workforce-management/imports/{importId}/historical-queue-metrics
```